**Which Python package talks to the Idira SWA Agent, and do I pass the Anthropic audience as a plain string?**

Install the third-party `spiffe` package with `pip install spiffe`, and pass the audience as a set of strings, not a bare string. `JwtSource()` connects to the Secure Workload Access (SWA) Agent socket named in `SPIFFE_ENDPOINT_SOCKET`. Its `fetch_svid` method returns the JWT-SVID, the short-lived token carrying your SPIFFE ID, and `.token` gives the string to return:

```python
from spiffe import JwtSource

AUDIENCE = "https://api.anthropic.com"

jwt_source = JwtSource()


def fetch_jwt_svid() -> str:
    svid = jwt_source.fetch_svid(audience={AUDIENCE})
    return svid.token
```

This function is the token provider that the Anthropic Python SDK calls when it needs a new access token through Workload Identity Federation.